A translation agency on Claude Enterprise opens a claude.ai project for every client job. Its developer has four requests in the queue: bill each job's Claude spend to its job code, rank the most expensive jobs, pull figures for a single client's code, and feed everything into the agency's accounting database.

All four are cases for Usage and Cost Analytics API reports by project and project tag, where a project tag is a key-and-value label on a project, such as `cost_code` set to `CC-4410`. The reports fit when an organization:

- charges project work back to a cost center, client-matter number or other code
- wants to know which projects cost the most
- needs numbers for only one project or one code
- loads per-project usage and cost into its own systems

The feature is in beta (header `analytics-usage-cost-2026-08-24`) and limited to Claude Enterprise organizations.